`platformOverrides` is the attribute of `sessionStatusLine` in Claude Desktop on 3P that assigns a different status line program to Windows, macOS or Linux. An older version of the app rejects the whole `sessionStatusLine` setting if the attribute is present, and shows no status line at all. Add `platformOverrides` only after every device has been updated.